The owner of a laundromat chain asks for a settings screen in the machine-monitoring agent, with a switch labeled "reason after each check". The product has one version on the Messages API and another on Managed Agents, and its developer needs to know what each one does before drawing that switch.

The behavior is called interleaved thinking: reasoning that happens after a tool returns and before the next call or the answer. In both products it is part of adaptive thinking, but usage differs.

* **Messages API:** on by default.
* **Managed Agents:** always on, because Managed Agents sets adaptive thinking.

The Managed Agents version therefore has no on or off state to expose for this behavior. Two supported models are exceptions: Claude Opus 4.5 and Claude Haiku 4.5 interleave only with extended thinking, which is deprecated, together with the beta.